# Recipe: turn a Messages API cURL snippet into an `ant` command on a Mac

**You start with** a working cURL request to Claude that authenticates with an API key stored in `ANTHROPIC_API_KEY`:

```bash
curl https://api.anthropic.com/v1/messages \
  -H "content-type: application/json" \
  -H "x-api-key: $ANTHROPIC_API_KEY" \
  -H "anthropic-version: 2026-10-21" \
  -d '{"model": "claude-opus-5-6", "max_tokens": 1000, "messages": [{"role": "user", "content": "Explain tides in two sentences."}]}'
```

**You end with** the same question asked through `ant`, the Claude Platform command-line tool.

1. Put `ant` on the machine. Having an API key does not give you the CLI, so install it before going further. macOS offers two quick routes, and either one is enough:

   ```bash
   brew install anthropics/tap/ant
   # or
   curl -fsSL https://platform.claude.com/install/ant.sh | sh
   ```

   The second line is the script that Linux and WSL users run as well.

2. Carry `model` over as `--model`.

3. Rewrite `max_tokens` with a hyphen, giving `--max-tokens`.

4. Take the object out of the `messages` array and pass it to `--message`. The flag name is singular, and its value is one object holding `role` and `content`.

5. Leave the key where it is. The CLI picks up `ANTHROPIC_API_KEY` from the environment automatically.

The finished command:

```bash
ant messages create \
  --model claude-opus-5-6 \
  --max-tokens 1000 \
  --message '{role: user, content: "Explain tides in two sentences."}'
```

Running it prints the Messages API's JSON response in the terminal.